**`user_profile_id` revocations have a one-day retry limit after `503`**

`user_profile_id`, sent to the Claude Platform OAuth (beta) revocation endpoint, ends all of your app's connections on one user profile. If that request returns `503`, retry it within a day. A later retry still ends active connections, but it doesn't revoke what remains of the connections that the failed request ended, such as their OAuth tokens. To clear those remains, send each `connection_id` you stored. A request made with `connection_id` has no such limit and can be retried at any time.